**Entries in `background_tasks` for Claude Code Stop hooks**

`background_tasks` is an array in the input of a Claude Code `Stop` hook, and each entry describes one in-flight task. An entry has an `id`, a current `status`, a free-text `description`, and a `type`. The description is capped at 1000 characters, with an in-string `… [+N chars]` marker when clipped. The type is a friendly label such as `shell`, `subagent`, `monitor`, `workflow`, `teammate`, `cloud session`, or `MCP task`, and unrecognized types fall back to the raw discriminant.

```json
{
  "id": "task-001",
  "type": "shell",
  "status": "running",
  "description": "tail logs",
  "command": "tail -f /var/log/syslog"
}
```